**Do hooks saved in the Enterprise Admin Console reach Claude Code?**

*Q: Our admin saved some hooks in Anthropic's Enterprise Admin Console a while back, and I always assumed Claude Code ignored them. Is that still the case?*

That assumption is out of date. Claude Code 2.1.336, released on December 3, 2026, added hooks and a status line to the settings that Claude Code applies from an organization managed in Anthropic's Enterprise Admin Console. The change covered hooks that were already saved in the console, so the ones your admin stored earlier were included along with any new ones. It's worth reviewing those older hooks, since they became part of what Claude Code applies. To see which version a machine has installed, run:

```
claude --version
```